# A relaunch enforcement value that Claude Desktop ignored with a warning

On Claude Desktop v1.40609.0 (2026-08-27), an hours value for relaunch enforcement had no effect when it arrived through device management or a local configuration file; the app ignored it and raised a warning. Only configuration served from a bootstrap URL could set it, at the JSON path `bootstrap.relaunchEnforcementHours`. Device management became a valid source with v1.46388.1 (2026-09-04), which also made a breaking move of the nested value to `lifecycle.relaunchEnforcementHours`. The flat MDM name of this integer key stayed the same: `relaunchEnforcementHours`.